# Decision Guide: Choosing Credential and Access Controls for an Agent

These questions follow the credential recommendations in Anthropic's guide "Zero Trust for AI Agents".

**What does every agent start with?** The baseline is a short-lived credential issued by an identity provider. Tokens that expire in minutes rather than days are worth less when stolen, and automated refresh keeps operations running without long-lived secrets.

**Can the organization run a Certificate Authority?** Where resources permit, the guide recommends one that enrolls agents, issues short-lived certificates and maintains Certificate Revocation Lists or OCSP responders for real-time validation. Without PKI expertise, the alternative is cloud-native managed identity services and secret management platforms like HashiCorp Vault, which handle automated rotation and centralized revocation.

**Is the target a production system or a sensitive internal tool?** If so, bind credentials to attested hardware, so that stolen material cannot be exported from a compromised host. The rule covers calls between production services as well as calls from humans to services.

**Does a person authenticate anywhere in the loop?** Make phishing-resistant 2FA, meaning FIDO2 or passkeys, the default. SMS-based codes do not meet the bar for the guide's Foundation level.

**How can standing access be avoided?** Just-in-time (JIT) access grants a permission only when it is needed, for specific resources and a defined duration, then revokes it right after use. A compromise of agent infrastructure then yields no cached credentials. Tokens should last minutes, not hours or days.

**Should the decision depend on context?** Attribute-based access control (ABAC) weighs factors such as agent identity, resource sensitivity, requested action, time of day, source location and current risk score. It can allow reads of low-sensitivity data while demanding step-up authentication for sensitive records, or permit routine queries while blocking bulk exports, without a new role for every access pattern.